`api_key:` and `aws_region:` are the two keyword arguments that set up bearer token authentication on `Anthropic::BedrockClient.new` in Anthropic's Ruby SDK. The first carries the Amazon Bedrock bearer token, which replaces AWS credentials, and the second names the region. The finished client calls Claude on the `bedrock-runtime` endpoint through `client.messages.create`, given a model ID such as `us.anthropic.claude-opus-4-6-v1`.

```ruby
require "anthropic"

client = Anthropic::BedrockClient.new(
  api_key: "your-bearer-token",
  aws_region: "us-west-2"
)
```